**Listing External Storage to locate a registration**

`GET /v1/organizations/external_storage` lists an organization's External Storage, the records that Anthropic keeps of buckets registered for customer-owned storage in Enterprise Frontier Safeguards (beta). It is the way to find the existing record when Anthropic refuses to register a bucket a second time. Sent with cURL, the request carries `anthropic-version: 2026-10-21`, `anthropic-beta: efs-2026-10-01` and an `org:admin` access token in the `authorization: Bearer` header.